Once a request sets `task_budget`, the Claude API injects a budget-countdown marker into the conversation on the server side. The marker states how many tokens are left in the current agentic loop and appears throughout the conversation. Its value changes as a supported model such as claude-mythos-5-2 produces thinking, tool calls and output, and also as the model processes tool results. Claude uses the signal to pace itself. Task budgets are in beta and require the header `task-budgets-2026-03-13`.